**Do I have to set up a git name and email myself on a self-hosted Claude Code runner?**

Not if you let the runner do it. On Claude Code self-hosted environments (public beta on Team and Enterprise plans), start the runner with `--configure-git`, or set `SELF_HOSTED_RUNNER_CONFIGURE_GIT=1`. At startup the runner then writes global git config, including `user.name = Claude` and `user.email = noreply@anthropic.com`, the same identity that Anthropic-hosted sessions commit under. Without the flag or the variable, the runner leaves git identity unconfigured.

One limit catches people: the flag does nothing about push credentials. Sessions can commit as Claude, but you still provide whatever lets them push to your git host in the runner image.